**Briefing for Protocol Reviewers: Responsibility, Follow-Up and Severity Records**

Reviewers checking a draft built from FDA-Clinical-Protocol-Template.md, the Phase 2 and 3 template in the clinical-trial-protocol skill of Anthropic's anthropics/healthcare repository, can look for three things in the adverse event (AE) subsections. The template mixes instructions, which are to be deleted, with example text, which may be kept, tailored or removed.

**A named decision-maker for expectedness.** The example text for 8.3.3.3 (Expectedness) contains an <Insert role> placeholder for whoever determines whether an AE is expected or unexpected. It also states the standard that person applies: an AE is unexpected if its nature, severity or frequency is not consistent with the risk information previously described for the study intervention.

**A follow-up plan that matches the safety assessments.** The instructions for 8.3.4 (Time Period and Frequency for Event Assessment and Follow-Up) ask the writer to explain how AEs and serious adverse events (SAEs) are identified and then followed until resolved or considered stable. Procedures for recording and follow-up, and the assessment tools used to monitor AEs, should agree with Section 8.2, Safety and Other Assessments. The draft should also say how long follow-up lasts after an event appears, with 1 week and 2 months given as examples.

**Records that show how an event changed.** In the 8.3.4 example text, a change in an AE's severity is documented so that the time spent at each level of severity can be assessed. An AE characterized as intermittent needs the onset and duration of every episode documented.

The skill's README warns that it produces preliminary protocols only, which do not constitute official FDA or IRB determination or approval.